# Decision Guide: Switch Claude Models or Lower Effort?

In Claude Chat and Cowork, two levers balance what a task costs: the selected model, and the effort setting, which governs how thoroughly Claude works on its own before answering. They trade away different things.

| Lever | What changes | What to expect |
|---|---|---|
| Model | Capability and cost | Moving from a model like Opus to Sonnet is cheaper per token but less capable. |
| Effort | Cost | The model's judgment, reasoning ability and pattern recognition stay intact. |

**If you are close to your usage limit and considering an older or smaller model,** lower effort on the newer model first. A frontier model at medium or low effort often outperforms an older model running at high or maximum effort.

**If you worry that lower effort weakens the model,** consider what it actually removes. A frontier model keeps its core capabilities at a lower setting. What it gives up is time spent on activities such as planning, exploring options more thoroughly, re-reading and verifying its work.

**If you are comparing models by price per token,** look at cost per completed task instead. Tokens are the small units of text Claude processes, and their price can diverge significantly from what a finished task costs. On a difficult problem, a frontier model working efficiently often costs less per task than a smaller model struggling through it, even at a higher per-token price. Better judgment lets the frontier model spend tokens on what matters, so it is more likely to solve the problem in one careful pass, with fewer follow-up prompts and less redirection.